**Admin token and our API gateway**

*My shell sets `ANTHROPIC_BASE_URL` to our team's gateway. Anything to watch for when I export an `org:admin` token for Anthropic's Admin API?*

Yes: clear that variable first. If `ANTHROPIC_BASE_URL` names a proxy or gateway, that service receives your admin token. After logging in with the `ant` CLI under an `admin` profile, use this order:

```bash
unset ANTHROPIC_BASE_URL
export ANTHROPIC_AUTH_TOKEN=$(ant auth print-credentials --profile admin --access-token)
```

There is a side effect to undo later. While the variable is unset, calls from that shell bypass your gateway. Once the admin work is over and the admin token is unset, either give `ANTHROPIC_BASE_URL` its earlier value again or close the shell.